Amara, a podcast producer, wants Claude to remember that her show notes always use British spelling. The detail didn't survive her memory import from another AI service, and she has been repeating it in each chat.

Her Claude account is on the legacy memory experience, which shows Memory in Settings > Capabilities or a "Generate memory from chat history" setting in the updated Settings layout. On legacy memory, specific information is added as an edit. In the updated layout, she goes to Settings > Your Claude and selects "Open" or "Manage" next to Claude's memory. In the older Settings layout, she goes to Settings > Capabilities and clicks "View and manage memory." From there she adds the spelling preference as an edit to Claude's memory.